The `anthropic-version` header is an optional string header on the Claude API's Add RBAC Group Member endpoint, `POST /v1/organizations/rbac_groups/{rbac_group_id}/members`, which adds a User to an RBAC Group. A curl request to the endpoint can set it to `2026-10-21` with this option:

```bash
-H 'anthropic-version: 2026-10-21'
```

The endpoint is in the RBAC Groups API, available to Claude Enterprise organizations only.